**MCP servers only offer tools, right?**

*I've been thinking of an MCP server as a bag of functions that Claude Code can call. Is that the whole picture?*

Tools are one of three main components. A Model Context Protocol (MCP) server, which connects Claude Code to an outside service or capability, can expose functionality to Claude in these forms:

- **Tools** are for taking actions.
- **Prompts** are for templates.
- **Resources** are for accessing data.

A tool named `document_path_to_markdown` that converts a Word file to markdown is an example of the first kind. When you design a server for Claude Code, sort what you want to offer by purpose: an action belongs in a Tool, a template in a Prompt, and data access in a Resource.